If an installation of Claude Desktop on 3P ignores the `chatsAndSessions` and `header` fields of a tag definition, check whether it is older than 19.28495.1, because earlier versions skip those two fields. That same release, 19.28495.1, is the minimum for tagging chats, sessions, and scheduled tasks, and for tagging Code sessions that run over SSH or in WSL. An installation below 18.57950.1 doesn't support tags at all. These version requirements apply to usage tags, the beta feature for labeling work to track its cost.